**The Admin role in the Claude Console (Claude Platform on AWS)**

Admin is one of two Claude Console roles on Claude Platform on AWS; the other is Developer. A principal with the Admin role can see request metadata on the Console's **Logs** page. An Admin session can also change settings that sit outside AWS IAM, including spend limits for the organization and for each workspace.